**Q: Before cutting production over to Claude Fable 5.2, which model should I test against to catch history edits? We're on Claude Opus 5.5 and use the MCP connector.**

Start with the model you run today. Run the prefix check failure test against Claude Opus 5.5 (or Claude Fable 5.1, for teams on that model). It finds mid-conversation edits to `system`, `tools` or earlier messages, which cause a 400 error on Claude Fable 5.2 when thinking blocks are sent back.

If you use the MCP connector without pinning a server's tool list, run the test against `claude-fable-5-2` too. A tool list that changes between requests counts as an edit for Claude Fable 5.2 thinking blocks, but not for blocks from Claude Opus 5.5 or Claude Fable 5.1.